**Screenshots in computer use and browser use conversations**

Computer use and browser use conversations can contain screenshots, and their presence matters to the Claude API prompt cache. The cache is a prefix hierarchy of `tools`, then `system`, then `messages`, and screenshot presence affects the `messages` level. This lines up with the general rule for images: toggling between images present and images absent invalidates the messages cache.